An equity research associate has just watched a company report its quarter, and her senior analyst asks whether the reasons they liked the stock still hold. She needs a structured way to answer point by point. The report-structure template of the earnings-analysis skill, part of the earnings-reviewer agent plugin in Anthropic's financial-services GitHub repository, gives pages 6-7 of the DOCX earnings update to the Updated Investment Thesis. Its Thesis Impact Assessment runs 1-2 pages. Each key thesis pillar is restated as a ■ bullet and given a status, followed by 150-200 words on the evidence from the results:

```
■ **Thesis Pillar 1: [Original thesis statement]**

Status: [STRENGTHENED / UNCHANGED / WEAKENED]
```

The analysis then says whether the quarter supported or challenged that pillar and names the specific evidence. Pillars 2 and 3 get the same treatment.